Anthropic's Claude for the legal industry guide lists twelve plugins designed for legal professionals. They are Commercial Legal, Corporate Legal, Employment Legal, Privacy Legal, Product Legal, Regulatory Legal, AI Governance Legal, IP Legal, Litigation Legal, Law Student, Legal Clinic, and Legal Builder Hub. In Claude, a plugin is a single installable package that bundles skills (reusable workflows), subagents (narrowly scoped helper agents), and connectors (access to data sources) for one practice area. Anthropic says these twelve expand beyond its initial legal plugin, which launched in early 2026.